**Q: Our team starts Claude Code through an in-house launcher program. On exit, the hint about resuming doesn't name our launcher, which confuses people. Can we change what it says?**

Yes. Have the launcher set `CLAUDE_CODE_RESUME_HINT_COMMAND`. Claude Code 2.1.323, released November 12, 2026, added this variable for programs that start Claude Code. The exit hint is the message shown when Claude Code exits that names a command for resuming. When the starting program sets the variable, that hint names the program's own resume command, so your users are pointed back to your launcher. The variable is meant to be set by the program that does the starting, and the Claude Code it starts needs to be version 2.1.323 or later.